Who is this character, and what does it do when a given situation arises? A developer who wants Claude to stay in character has a prompting technique for each question. The identity question, covering role and personality, is answered in the system prompt. The behavior question is answered by writing out common scenarios along with the response expected for each, so that Claude can deal with diverse situations and not break character. These are known as using system prompts to set the role and preparing Claude for possible scenarios.